**4,096 characters, 512 MB, 10,000 members, 500 channels**

Four numbers bound a Zoom Team Chat integration. 4,096 is the maximum number of characters in a message. 512 MB is the largest file size. 10,000 is the cap on members per channel, and 500 is the cap on channels per user. These figures are the ones given by the Zoom plugin for Claude, a partner-built plugin in Anthropic's knowledge-work-plugins repository, in its skill named build-zoom-team-chat-app.